**Q: If I ask one of Decagon's Claude-powered agents for a refund, it actually processes the refund rather than telling me how to request one, correct?**

Correct, according to Decagon CTO and co-founder Ashwin Sreenivas. In Anthropic's case study on Decagon, a customer support platform, he said the AI agents complete tasks for customers rather than only answering questions. His example was a refund: instead of giving instructions, the agent checks eligibility, processes the refund through the payment system, and handles all the steps a human agent would have done. The case study also states that with Claude, end-users resolve issues without human intervention in most cases, which stops short of claiming every case.